**How can I tell why a Safety Case closed?**

*One of our cases isn't open anymore. Did Anthropic get our response, or did we miss the deadline?*

Check `status.reason.type`. In the Safety Cases API, a beta part of the Compliance API, a closed Safety Case has `status.type` equal to `closed`, and the reason field explains the outcome:

- `responded` means that Anthropic has your response.
- `window_ended` means that no valid response reached Anthropic within 7 calendar days of the case's `created_at`.
- `ended_by_anthropic` means that Anthropic ended the Safety Case before that point.

So `responded` confirms receipt, while `window_ended` is the missed-deadline result. Anthropic can introduce more close reasons, so let your code accept values beyond these three.